**True or false: five statements about Claude Fable 5**

**1. "System card" is another name for the system prompt.**
False. Claude Fable 5 has both, and they are distinct. Safety evaluations and deployment decisions are the subject of the system card. The system prompt is the one that Claude Fable 5 uses on claude.ai and the Claude apps.

**2. The system card for Claude Fable 5 covers a second model.**
True. Claude Mythos 5 is documented in the same card, published at https://www.anthropic.com/claude-fable-5-mythos-5-system-card. A reader interested in either model opens that address.

**3. A legacy model can no longer be called.**
False for Claude Fable 5. Its status is Active (legacy): it remains available, although developers should consider migrating to Claude Fable 5.2, the current Fable model. Retirement will come no sooner than June 9, 2027.

**4. Only legacy models appear on the "Model deprecations" page.**
False. Despite its title, the page at platform.claude.com/docs/en/about-claude/model-deprecations gives lifecycle status and retirement commitments for every Claude model. A developer who wants to know whether Claude Fable 5, or any model considered as its replacement, is still supported checks there.

**5. One cache-read percentage applies across all Claude models.**
False. A prompt caching read costs 10% of the base input price on Claude Fable 5, or $1 per million tokens. The share is 2.5% on Claude Fable 5.2 and 5% on Claude Opus 5.6 and Claude Sonnet 5.6. Caching rates are published together with batch discounts in the complete price list at platform.claude.com/docs/en/about-claude/pricing, the Claude Platform Pricing page.